Lucía leads developer tooling at an online retailer. One GitHub account keeps publishing Claude Code plugin catalogs that broke her team's workflows, and posting warnings in chat hasn't stopped people from adding them.

The `blockedMarketplaces` managed setting fits, because it names the marketplace sources Claude Code must refuse. A marketplace is a catalog of plugins, and its source is where Claude Code fetches it from. This entry blocks every marketplace repository under one GitHub owner:

```json
{
  "blockedMarketplaces": [
    { "source": "github", "repo": "untrusted-org/*" }
  ]
}
```

The blocklist takes the same source objects as the `strictKnownMarketplaces` allowlist, such as `github`, `git`, `url`, and `hostPattern` entries. Claude Code checks the blocklist first, so if Lucía also keeps an allowlist, a source that appears on both lists is blocked.